An organization on Claude Platform on AWS keeps a record of which AWS KMS key ARNs it has registered as customer-managed encryption keys (CMEK). Working with that record does not create, alter, or disable the underlying keys in AWS KMS. A registration cannot be removed while a workspace still uses its key: the attempt is rejected. Removal is authorized by the IAM action `DisableKey`, and the other actions over the record are `RegisterKey`, `GetKey`, `ListKeys`, and `UpdateKey`.